**Q: Our platform team wants Launch Radar from anthropics/claude-for-legal running by Friday. It's a finished product we just deploy and switch on, right?**

No. The Launch Radar README describes it as "a cookbook, not a product" and says that it will not work out of the box. Four pieces of adaptation come first: pointing the MCP connectors at your launch tracker, loading your risk calibration (the product counsel's guide for sorting launches), setting the scan cadence, and configuring where the memo goes. The directory is the Managed Agent cookbook for `POST /v1/agents`, and it shares its source with the `launch-watcher` Claude Code plugin agent, so the plugin agent and the managed template are built from the same material.